To see which reporting categories your Claude Enterprise organization has defined for claude.ai projects, along with their IDs, put your Enterprise Admin API key in `ANTHROPIC_API_KEY` and run this with the Python SDK:

```python
client = anthropic.Anthropic()

for tag_key in client.beta.organization.apps.project_tag_keys.list():
    print(f"{tag_key.key}: {tag_key.id}")
```

A line of output looks like `cost_code: tkey_011CApj74oBi3YEPAowfXi4W`. The categories are called tag keys, part of the beta project tags feature, and the call that iterates over them is `project_tag_keys.list()`.